A request that lists an agent's versions through the Claude API's beta Managed Agents endpoint, List Agent Versions, can carry three optional headers. A version string such as `2026-10-21` goes in `anthropic-version`. An array of AnthropicBeta values goes in `anthropic-beta`. A workspace ID string, which the Claude Platform on AWS example sends, goes in `anthropic-workspace-id`.